A user researcher at a fitness app, Lamar Green, sometimes needs one deep conversation, sometimes a group discussion, and sometimes a broad poll. He would like to do all three from the place where he already works, which is Claude.

The august connector covers these three formats. august builds digital twins, which its listing describes as models of a company's users trained on that company's data to respond as each person would. Through the connector, Lamar can interview twins one-on-one, run full focus groups, or send surveys to whole segments, meaning groups of users, all directly in Claude. If he wants to probe a single person's reasoning, the interview fits. If he wants several twins reacting to the same topic, he runs a focus group. When the question concerns an entire segment, he sends a survey.